# Postmortem: A Conversation Store That Trimmed Claude's Thinking Blocks

**What happened.** A Python weather assistant on the Claude API saved each message to a database between requests. To save space, it ran this function on assistant content:

```python
def compact(content):
    return [b for b in content
            if b["type"] == "tool_use"
            or (b["type"] == "thinking" and b["thinking"])]
```

Some requests that returned a tool result then failed with a 400 error.

**Cause.** The team had treated the tool call as the end of Claude's turn. A tool loop counts as a single assistant turn however many requests it spans. The user message holding the result continues that turn, which closes only with Claude's full response. Claude resumes the same response and needs the reasoning behind its call.

The function discarded `thinking` blocks with empty text and every `redacted_thinking` block. The outcomes depend on what goes missing:

- Removing some blocks of a run of thinking blocks, editing them, or changing their order returns a 400 error.
- Retaining `thinking` without `redacted_thinking` leaves an incomplete turn, which can return a 400 error.
- Removing all thinking blocks costs Claude that reasoning, even if no error appears.

**Fix.** The store now saves the assistant message whole, with both kinds of block in their original order. A block with empty text goes back with its `signature`:

```json
{
  "role": "assistant",
  "content": [
    {"type": "thinking", "thinking": "", "signature": "EqMBCkYICxIM..."},
    {"type": "tool_use", "id": "toolu_01CswdEQBMshySk6Y9DFKrfq",
     "name": "get_weather", "input": {"location": "Paris"}}
  ]
}
```

This message follows the original user question and precedes a user message whose `tool_result` block carries the matching `tool_use_id`. The loader accepts messages with no `thinking` block too, because Claude decides afresh on each request whether to think.

**Alternative considered.** The tool runner returns these blocks automatically.